**Q: I ran `/auto-mode-setup` in Claude Code. How can I tell the new trusted destinations actually registered?**

Run this command:

```
claude auto-mode config
```

It lets you confirm that the change took effect. Use the same check when you add a destination to `autoMode.environment` by hand, which is the setting that tells auto mode's classifier what infrastructure you trust. Both routes address repeated denials for one destination: you write the entry yourself, or `/auto-mode-setup` has Claude Code draft the entries.

Don't confuse it with `claude auto-mode defaults --label`, which shows the wording of a rule built into Claude Code. After you've confirmed your entry, ask Claude to retry the blocked call so the classifier evaluates it again.